A bowling-league app written in C# starts a reorganization of its agent's notes, sees that the job is underway, and raises an alert because no destination ID has appeared. Shortly afterward the ID is there.

Nothing failed. In Claude Managed Agents, a dream (the research-preview job on the Claude API that builds a reorganized memory store from an existing store and past sessions) begins `running` before it has an output to report. The workflow first clones the input memory store, and only after that does the output store's ID show up in the dream's `outputs` array, spelled `Outputs` in C# and Go. A `running` dream can briefly report that array as empty.

The fix is to drop the alert for this case: when the status is `running` and `Outputs` has no entries, the app should retrieve the dream again a little later.